Camille sets up Claude Code for a French-speaking team that uses Amazon Bedrock. Her list has three wishes: session titles in French, link badges at the bottom of the screen for text matching a pattern, and credential caching that follows the credentials' real lifetime.

Claude Code 2.1.176 covers all three. Session titles are generated in the language of the conversation, and the `language` setting pins a specific language if Camille wants French regardless. The new `footerLinksRegexes` setting provides regex-matched link badges in the footer row, and it is configurable via user or managed settings. For Bedrock, credentials from `awsCredentialExport` are now cached until their `Expiration` instead of for a fixed 1 hour, so the cache period comes from the expiry value that accompanies the credentials.